# Moving a Claude Code session to another folder

Lars started Claude Code in his `frontend` folder and spent an hour working out an API change with Claude. The next step lives in the sibling `backend` folder. His usual fix is to quit, relaunch there, and explain the whole plan again.

Claude Code's `/cd <path>` command saves him that repetition. It moves the current session to a new working directory and keeps the conversation, so the discussion about the API change comes along:

```
/cd ../backend
```

If he can't recall the exact folder name, he types a partial path after `/cd`. Claude Code shows matching directory suggestions, and pressing `Tab` accepts one.

A related command, `/add-dir <path>`, adds a working directory for file access. Lars wants the session itself to move, so `/cd` is the one he picks.